`auth.claude.com` hosts the approval page for Linked billing, a beta feature of the Claude API. This is where a customer agrees to let a developer's app bill usage to their organization. The page works with whichever Claude account is currently signed in to the browser, and the only organizations it offers are the Claude organizations of that account.